**How the `/diff` pane stays current**

Claude Code's `/diff` pane, from the built-in `diff` mod, shows the session's uncommitted changes beside the transcript and updates itself. It refreshes as Claude edits files and as Claude runs shell commands. While the pane is open it also polls the repository's HEAD, so a commit or checkout made elsewhere shows in the pane too.